**Worked example: adding a refusal fallback to Claude Fable 5.2 in Python**

A developer sends requests to Claude Fable 5.2 (`claude-fable-5-2`) and wants a second model to try whenever a request is declined on policy grounds. The Claude API offers server-side refusal fallbacks in beta for this. They are opt-in. A request without the `fallbacks` parameter simply stops when refused, and Fable 5.2 code should include the parameter by default.

With the Anthropic Python SDK, the developer names the beta and the fallback model:

```python
import anthropic

client = anthropic.Anthropic()

response = client.beta.messages.create(
    model="claude-fable-5-2",
    max_tokens=16000,
    betas=["server-side-fallback-2026-07-01"],
    fallbacks=[{"model": "claude-opus-4-8"}],
    messages=[{"role": "user", "content": "..."}],
)

for block in response.content:
    if block.type == "fallback":
        print(f"{block.from_.model} declined; {block.to.model} continued")
```

Suppose Claude Fable 5.2 declines partway through its output. The API re-runs the same request on `claude-opus-4-8` within the same call, so the developer writes no retry code.

The loop then prints the switch point. Each model that ran and declined during the turn leaves one `fallback` block in `response.content`. In it, `from_.model` is the decliner and `to.model` is the model that took over.

Both parts are charged. The mid-stream decline bills at normal rates, and the rescue bills at the rates of the fallback model, here Claude Opus 4.8. Cache repricing is applied automatically.

Server-side fallbacks are unavailable on Amazon Bedrock, Vertex AI and Microsoft Foundry, and the Batches API rejects the parameter.